FeatPaper is a plugin listed in the Claude marketplace, the plugin directory on claude.com. Its listing names FeatPaper as the maker, so the plugin and its developer share one name. The entry also carries the label "Anthropic verified". According to the listing, the plugin makes documents and reports as desktop and mobile PDFs and registers them on FeatPaper.